# What happens if...? Edge cases in Managed Agents tool handling

Each case concerns Claude Managed Agents (beta, header `managed-agents-2026-04-01`) and custom tools, which your own system executes. Code is Python.

**...I approve a custom tool call and send nothing else?** The call remains unanswered. A call whose `evaluated_permission` is `ask` needs this event, with `"allow"` or `"deny"`:

```python
client.beta.sessions.events.send(
    session.id,
    events=[{"type": "user.tool_confirmation", "tool_use_id": event.id, "result": "allow"}],
)
```

After allowing it, run the tool and return a `user.custom_tool_result`.

**...I send an allowed call's result before the session goes idle?** That is permitted. Without async tools (which let the agent continue while a call waits), `session.status_idle` with `requires_action` still arrives for the call, and you can ignore it.

**...I send the result twice?** The server accepts the second one, and it changes nothing.

**...my client restarts while the session is paused?** Read `stop_reason.event_ids` on the latest `session.status_idle` event, which may be incomplete with async tools. Calls you approved still read `ask`, so check the session's events for your confirmation first. Pass over any call whose session thread has terminated or already holds an `agent.tool_result` or `user.custom_tool_result` for it that you didn't send.

**...a subagent makes the blocking call?** In a multiagent session the server cross-posts it to the primary thread.

**...the call closes during approval?** A basic loop over `client.beta.sessions.events.stream(session.id)`, which answers custom calls by permission and exits on idle only when `event.stop_reason.type != "requires_action"`, runs the tool anyway, for example after an interrupt or another client's denial. Such a loop also lacks handling for dropped streams, restarts, and confirmations for built-in or MCP tools. For production in Python, TypeScript, or Go, consider the SDK's tool runners, which reconnect for you.